Two plugin marketplaces with two different tokens need two scripts in Claude Desktop on 3P, because a credential script receives no arguments and no indication of which marketplace it serves. Proxy handling has a related limit. The `HTTPS_PROXY` and `HTTP_PROXY` variables passed to the script match the marketplace's host, so a token-issuing server behind another proxy requires the script to set that proxy itself. Both limits apply to the marketplace credential helper, the executable that a marketplace entry names in `credentialHelper`.